**Q: My MCP client has several subscriptions open. When a notification arrives, how do I tell which one it belongs to?**

Read `"io.modelcontextprotocol/subscriptionId"` from the notification's `_meta`. Under Model Context Protocol (MCP) version 2026-07-28, a server MUST put this key on every notification it delivers through a `subscriptions/listen` stream. Its value is the JSON-RPC ID of the `subscriptions/listen` request that opened that stream, so you can match it against the IDs of the listen requests you sent. That ID is a `RequestId`, which means a string or a number.

Don't treat a missing key as a server bug in every case. Notifications that travel outside a subscription stream don't have it; progress notifications for an in-flight request are one example.